The file `~/.claude/keybindings.json` holds Claude Code's key mappings, and those settings reload live when they change. If a default shortcut does not suit you, it can be reassigned, because every key is open to remapping. The command to run inside Claude Code for this is `/keybindings`.